# Timeline of a Ralph Loop Run

The Ralph Loop plugin for Claude Code repeats a single prompt until a task is done. Its help command expresses the underlying Ralph Wiggum technique as a Bash loop that keeps piping one prompt file to Claude:

```bash
while :; do
  cat PROMPT.md | claude-code --continue
done
```

The plugin achieves the repetition with a stop hook, which intercepts attempts to exit. A run unfolds in this order.

1. **Start.** The user runs `/ralph-loop` with a prompt. According to the help command, this creates the state file `.claude/.ralph-loop.local.md`.
2. **Work.** Claude takes the prompt and works on the task, modifying files as it goes.
3. **Exit attempt.** Claude tries to exit.
4. **Interception.** The stop hook catches the exit and feeds in the same prompt.
5. **Next iteration.** Claude sees its previous work in the files and improves it. Steps 2 to 5 then repeat with an unchanged prompt.
6. **Ending.** The cycle continues until the completion promise, a phrase that signals the task is finished, is detected, or until the maximum number of iterations is reached.

**Cancelling an active run.** While a loop is active, the user can issue `/cancel-ralph`. That command checks whether an active loop state file exists, removes `.claude/.ralph-loop.local.md`, and reports that the loop was cancelled along with the iteration count.